Dale, an infrastructure lead, plans to process European customers' data in the company's US data center. He assumes European privacy law has nothing to say about it, since the company and its servers are both American.

The `compliance-check` skill in Anthropic's Legal Productivity Plugin (GitHub repository anthropics/knowledge-work-plugins) describes the scope differently. According to its privacy overview, the GDPR (General Data Protection Regulation) "applies to processing of personal data of individuals in the EU/EEA, regardless of where the processing organization is located." By that description, what matters is where the individuals are, and a US location does not take the company out of scope.

Dale's legal team can run the plan through the skill:

```
/compliance-check We need to process EU customer data in our US data center
```

The skill does not provide legal advice and says to verify current requirements with authoritative sources.